A solo developer ships a desktop MCP client for editing podcasts. He wants it to identify itself to servers it has never met, so he tries giving them his website's bare address, and on his test machine a plain http link.

The mechanism he wants is the OAuth Client ID Metadata Document, adopted by Model Context Protocol proposal SEP-991 (created 2025-07-07, now Final and kept as a historical record; the current specification is authoritative). The client's `client_id` is a URL where a JSON file describing the client lives. Both of his attempts break the rules. The client MUST host the document at an HTTPS URL that follows the RFC requirements, and the `client_id` URL MUST use the "https" scheme and contain a path component. A valid shape looks like this:

```
https://app.example.com/oauth/client-metadata.json
```

The bare domain has no path component, and the http link uses the wrong scheme.